# From Empty Page to Joined Meeting: A Timeline for Zoom Client View over the CDN

This timeline follows a developer who adds a meeting to a web page with the Zoom Meeting SDK for Web, using the guidance in the Zoom plugin's `zoom-meeting-sdk-web` skill.

**First, the choice of view.** The developer wants the familiar Zoom meeting interface, ranks quick integration above customization, and accepts a meeting that fills the page. Those are the three conditions under which the skill recommends Client View, the SDK's full-page option.

**Next, the signature server.** The developer clones Zoom's official auth endpoint sample with `git clone https://github.com/zoom/meetingsdk-auth-endpoint-sample --depth 1`, copies `.env.example` to `.env`, enters the SDK Key and Secret in `.env`, and starts it with `npm install && npm run start`.

**Then, the scripts.** The page loads the react, react-dom, redux, redux-thunk and lodash vendor files from `https://source.zoom.us/{VERSION}/lib/vendor/` (for instance `react.min.js`), which both views require. It adds `https://source.zoom.us/zoom-meeting-{VERSION}.min.js` for Client View; the embeddable Component View would use `https://source.zoom.us/zoom-meeting-embedded-{VERSION}.min.js` instead. Every `{VERSION}` becomes the latest `@zoom/meetingsdk` version on npm, `3.11.0` being an example.

**After initialization, the join.** When `ZoomMtg.init()` reports success, the page joins with the signature from the auth endpoint:

```javascript
ZoomMtg.join({
  signature: signature,
  meetingNumber: '1234567890',
  userName: 'User Name',
  passWord: 'meeting-password',
  success: (res) => {
    console.log('Joined meeting:', res);
  },
  error: (err) => {
    console.error('Join error:', err);
  }
});
```

**Finally, meeting information.** In the join's `success` callback, the developer can call `ZoomMtg.getAttendeeslist({})` and `ZoomMtg.getCurrentUser()`. The latter's own `success` callback holds the current user in `res.result.currentUser`.